**Controlling tool input and result size in transcripts**

*Session transcripts from the Claude Compliance API: how do I cap tool results but get as much tool input as allowed? Local and cloud both.*

Two truncation parameters handle this, `tool_use_input_max_bytes` and `tool_result_max_bytes`. They are validated the same way on the local transcript endpoint and on the remote (cloud) one:

```text
GET /v1/compliance/apps/sessions/local/{session_id}/messages?tool_use_input_max_bytes=-1&tool_result_max_bytes=2048
GET /v1/compliance/apps/sessions/remote/{session_id}/messages?tool_use_input_max_bytes=-1&tool_result_max_bytes=2048
```

A positive number is a byte count, so `2048` here sets 2,048 bytes for tool results. The value `-1` asks for the server maximum, which is still a maximum rather than unlimited output. A value such as `0` is neither form and fails with a 400 `invalid_request_error`.